Did the workspace get made or not? A developer building a farm-equipment troubleshooting bot needs that answer whenever a provisioning call fails. The call is an Admin API Create Workspace request that also attaches customer-owned storage, the Enterprise Frontier Safeguards (EFS, in beta) option that keeps Sealed Safety Data in the company's Amazon S3 bucket.

Six error codes mean that the workspace isn't created: `approval_required`, `baa_confirmation_required`, `human_review_on_with_external_storage`, `transcripts_storage_required`, `authorization_check_unavailable` and `grant_required`. The first four have the same meaning as they do for a request that attaches a bucket to an existing workspace.

For `authorization_check_unavailable`, wait the number of seconds in the `Retry-After` header, then send the request again. One code is different from these six: `workspace_created_incomplete` means that the workspace exists, so that request must not be sent again.